**My company qualifies for Enterprise Frontier Safeguards. That covers everyone using our free-form Claude assistant, right?**

No. A free-form assistant is a promptable offering: your customers (end customers) write open-ended instructions and get open-ended output. That gives them something close to general API access to Claude, and they decide what it is used for. For that reason each end customer has to be eligible for Enterprise Frontier Safeguards (EFS) at the point when you first serve them with EFS. Eligibility for zero data retention (ZDR), which applies on certain models, follows the same rule.

End customers who aren't eligible can still use your assistant. You serve them with standard data retention and human review, as described in [Covered models](https://support.claude.com/en/articles/15425695-covered-models).